Hermoso Social Scheduler is a plugin listed in the Claude marketplace. It lets a user publish and schedule their own posts to their own connected accounts. Besides sending and timing posts, the plugin shows the user what is currently queued and which posts performed. Its listing frames the scope around the user's own content and the accounts that the user has connected.